On Monday morning, a newsroom developer finds that the Claude agent setup behind the weekly digest is paused, and she wants to know why before she calls anyone.

The Anthropic Terraform provider (`anthropics/anthropic`, public beta) reports this through the `anthropic_beta_deployment` data source, which reads a Claude Managed Agents deployment, a configured instance of an agent. Its read-only `paused_reason` attribute explains why the deployment is paused. The attribute is tied exactly to `status`: it is non-null when `status` is `paused` and null otherwise. So a null `paused_reason` tells her the deployment is not paused, and a paused one always carries a reason. She prints both:

```hcl
output "digest_status" {
  value = data.anthropic_beta_deployment.digest.status
}

output "digest_paused_reason" {
  value = data.anthropic_beta_deployment.digest.paused_reason
}
```